**I'd guess Users is the tag with the most operations in the Zoom Phone API. Correct?**

No, Users comes second. In the endpoint inventory that the Zoom plugin for Claude keeps for the Zoom Phone API (anthropics/knowledge-work-plugins repository), a tag is a named group of operations, and the largest is Outbound Calling with 24. Users follows with 18. After those come Call Queues and Common Areas with 17 each, Shared Line Group with 16, Call Logs with 15, Auto Receptionists with 13 and Sites with 12. At the other end of the 47 tags, Shared Line Appearance and SMS Consent have only 1 operation each.